Code that inspects the identity behind each API key has to allow for an empty value, because the Claude Admin API returns `null` in that position for workspace keys. The other key types fill it in: `{"type": "user_actor", "user_id": "user_..."}` appears on a personal key, and `{"type": "service_account_actor", "service_account_id": "svac_..."}` appears on a service account key. The field in question is `principal`. This Python SDK snippet picks out the workspace keys.

```python
client = anthropic.Anthropic()

for api_key in client.organization.api_keys.list(limit=10):
    if api_key.principal is None:
        print(f"workspace key: {api_key.id}")
```